The layout in the playground skill's diff review template (anthropics/claude-plugins-official) has three areas. A commit header shows the hash, the message and the author/date. Beside it, the diff content lists files with their hunks, the blocks of changed lines, along with line numbers and +/- indicators. A prompt output panel is fixed at bottom-right; it holds a "Copy All" button and shows all comments formatted for the prompt.